Searching her own repository for "temperature" turns up nothing, so the developer of a tabletop trivia generator concludes that her calls to Claude Sonnet 4.5 use plain defaults. She wants the questions marked as AI-written. Her code, though, reaches Claude through an open-source wrapper she has never inspected.

A framework or client library might set the sampling parameters `temperature`, `top_p`, or `top_k` on her behalf. On Claude Opus 4.6, Claude Sonnet 4.6, Claude Opus 4.5, Claude Sonnet 4.5, Claude Haiku 4.5, and Claude Opus 3 (model access on request), a non-default value for any of them means the output might not carry Anthropic's text watermark.

Two places need a look: the wrapper's settings and the request body it actually sends. If either shows one of the three parameters being set, she removes it so that the request omits all of them.